With a professor meeting tomorrow, a student holding a draft protective order petition asks what she should finish first. The output of `/legal-clinic:draft`, a skill in Anthropic's claude-for-legal repository, includes a student review checklist to complete before showing the professor. She is to:

- read the whole draft and ask whether it says what she wants;
- check every fact against the client's actual documents, not just the intake notes;
- resolve each [VERIFY] flag (an assertion needing checking) with research, or strike it;
- fill each [FACT NEEDED] flag (a missing fact) with verified information, or remove the section;
- assess whether the legal theory is the right argument or better ones exist, which is her analysis and not the draft's;
- confirm caption, service and format against current local rules;
- complete the supervision step set by the clinic's CLAUDE.md style.